Keeping workspace management and Managed Agents resources in the same Terraform files doesn't mean giving them the same Claude API access. Organization resources and data sources point, through their `provider` line, at an aliased `provider "anthropic"` block. Anything with no such line falls to the unaliased default block. Before planning, confirm that the workspace in which the default block's credential acts already exists, because that block's Managed Agents resources are placed there.